Three assistants are on the roadmap at a cinema chain: one for a ticket-printer library, one for questions across departments, and one for editing poster copy. Each has more background material than a typical request uses, and the developer wants a way to split it up.

Agent Skills handle this through progressive disclosure: `SKILL.md` is an overview that links to other files, and Claude reads those only when the task calls for them. Anthropic describes three patterns.

- **High-level guide with references**: a quick start inline, with links to full guides, API reference and examples. This fits the printer library.
- **Domain-specific organization**: one file per subject area, so irrelevant context stays unloaded. This fits the cross-department assistant.
- **Conditional details**: basic content inline, with links to advanced content. This fits poster edits with occasional special cases.

Whichever is chosen, the `SKILL.md` body should stay under 500 lines.